**k-of-N recording**

k-of-N recording is the result format for evals that run each prompt more than once: a case is logged as "k of N reps passed" instead of a single pass or fail. A rep is one repetition of a prompt. Since model outputs vary from run to run, repeating prompts tightens the estimate of a Claude-powered app's score. Reps are especially worthwhile on a small set, or whenever the eval budget has room for them.